Setting `chatsAndSessions` to `required` on a usage tag (beta) in Claude Desktop on 3P makes the first message wait until the tag has a value. Creating a scheduled task waits in the same way. The setting applies to chats, sessions, and scheduled tasks outside a project and needs Claude Desktop 19.28495.1 or later. It doesn't guarantee complete tagging: a scheduled task that already exists doesn't ask for a value, for example, so usage without the tag can still reach your collector.

```json
{"name": "client", "chatsAndSessions": "required"}
```